An assistant for a community garden lets Claude call tools that reserve plots and log watering shifts. The developer has set `strict: true` on those tools, never asks for a JSON-shaped final reply, and so assumes that the data-retention note about response schemas has nothing to do with this app.

It does apply. Setting `strict: true` on tools is called strict tool use, and it uses the same grammar pipeline as structured outputs, the Claude Platform feature that makes Claude's response follow a JSON schema. The zero data retention (ZDR) terms for structured outputs therefore cover strict tool use as well. Eligibility is "qualified": prompts and Claude's outputs are not stored, and only the JSON schema is cached, for up to 24 hours since its last use. Restrictions apply to Covered Models. The garden assistant's strict tools fall under all of these terms.